Above the first user turn of a transcript, the full report viewer of the claude-api skill's hill-climbing workflow (`/claude-api hillclimb`) displays whatever document or image the eval case fed to the Claude app. Input material belongs to the case as a whole, so the runner records it on the case's result row and not on a conversation turn. For a case that starts from a PDF, the row in `results.jsonl` gains this entry:

```json
"attachments": [{"kind":"pdf","ref":"baseline/inputs/case_3.pdf","alt":"source doc"}]
```

The key that places the file there is the row-level `attachments` list.